**Skip mode in Claude Cowork**

Skip mode, labeled "Skip all approvals," removes both pauses and automatic checks from a Claude Cowork task. Connector tools set to "Always allow" or "Needs approval" are approved, and "Blocked" tools remain denied. The exception is a tool set to "Always ask": Claude is built to ask before each use of it even in Skip, although a scheduled task may finish without that tool. Skip should be used only when every action, connector, file, and app involved in the task is completely trusted.